**Troubleshooting: Claude answers a follow-up with an unrelated topic (Anthropic API)**

**Symptom.** The first request asks "What is quantum computing?" and gets a good response. The second request says "Write another sentence", and Claude replies with a sentence about something completely random.

**Cause.** The second request carried the follow-up alone. Claude had no memory of the quantum computing discussion, so it could not tell what "another sentence" was supposed to continue.

**Check.** Inspect the message list that the second request sent. If it holds a single entry, the earlier exchange was left out.

**Fix.** Build the conversation in this order:

1. Send the initial user message to Claude.
2. Add Claude's response to the message list as an assistant message.
3. Add the follow-up question as another user message.
4. Send the entire conversation history to Claude.

Each entry needs a role, which labels who produced the text. Text from the person takes the role `"user"`, and text that Claude returned earlier takes the role `"assistant"`. In Python, with `answer` holding the text of Claude's first reply, the corrected list for the second request looks like this:

```python
messages = [
    {"role": "user", "content": "What is quantum computing?"},
    {"role": "assistant", "content": answer},
    {"role": "user", "content": "Write another sentence"},
]
```

**Expected result.** All three messages now reach Claude together in one request. With the complete conversation context available, Claude understands that "Write another sentence" refers to quantum computing and expands on that topic.